"Can we get better answers without blowing the budget?" asks the product lead of a tutoring app built on the Claude Platform. Her cofounder, who watches the spending, adds a second question: what does a really good caching setup for their prompts look like?

Both topics came up in "Getting more out of the Claude Platform," a session at Code with Claude. For the product lead, the session presented the advisor strategy, which its description offered as the route to "a cost-effective intelligence boost." For the cofounder, it covered prompt caching, promising attendees that through live demos they would "see what great prompt caching looks like." Cutting cost and boosting intelligence were two of the session's three billed goals, and managing context was the third.

The two founders can see both demonstrations in the recording, which is linked from the session's page on claude.com.